**When traffic can start flowing through a new tunnel**

A tunnel with an ID and a domain in the Claude Console may still have no link to your private MCP servers. The link depends on a registered CA certificate and on your tunnel stack, deployed with Helm or Docker Compose, dialing in using the tunnel token. Until both have happened, there is no connectivity. Creation alone only provisions the resource, which is expected behavior for MCP tunnels, in research preview on Claude Platform.